Priya administers laptops for a data engineering team whose members open HTML reports from remote servers in the Claude Desktop Code tab. She pushed a setting meant to stop those previews from running scripts and wants proof that it works.

The setting is the `disableRemotePreviewScripts` managed setting, which covers HTML previews in SSH and WSL sessions. To test a computer, restart Desktop, then open any HTML file from an SSH or WSL session in the Browser pane, Desktop's built-in browser. If the notice above the preview says nothing about scripts, scripts still run there. Check three things:

* **Version**: the Browser pane needs Desktop v5.1231.0 or later.
* **Location**: use server-managed settings, or a Claude Code MDM policy or managed settings file on the computer running Desktop. Desktop doesn't read the key from the remote machine or WSL distribution.
* **Value**: it must be the JSON Boolean `true`.

```json
{ "disableRemotePreviewScripts": true }
```